A wealth manager reviewing a company's projections wants profitability percentages to read differently from dollar lines, and wants slipping profitability to catch the eye.

The formatting reference of the 3-statement-model skill, in Anthropic's anthropics/financial-services repository, covers margin rows. Margin % rows are indented, set in italics and shown to 1 decimal place. Trends are then treated by direction. A positive trend gets no special formatting, or a subtle green. A negative trend is flagged for review with subtle yellow. Where a margin is below the peer average, the reference says to consider highlighting it for discussion, which leaves that choice to the modeler.

In practice the manager indents and italicizes each margin row, marks a declining margin in subtle yellow, and decides whether a below-peer figure deserves a highlight.